**Q: We love having Claude in Slack, but I'd like to know which channels drive the bill. Is there a way to get that?**

There is. Call Anthropic's beta Get Cost By Dimension endpoint (`GET /v1/organizations/analytics/cost`) with `group_by[]=slack_channel_id`, and each row's `group.slack_channel_id` gives the Slack channel the usage originated from. Without that grouping, the field is null.

Expect null in grouped results too. It covers usage outside Slack, some Claude Tag (Claude in Slack) usage that has no channel recorded, and usage recorded before channel attribution was enabled. Because of the last two cases, the channel rows may not account for all of your Slack spend, especially over older date ranges.